Which application received an Okta access token, and which authorization server issued it, can both be read from the token itself. In Claude API Workload Identity Federation, where an Okta service app uses `client_credentials`, the authorization server's issuer URL appears in the `iss` claim. The Client ID that Okta generated for the application appears in the `sub` claim.